"It's only a GET, so read access should be enough," reasoned the developer of a 3D-print quoting service. Her own machines pick up agent jobs, and with a `Get*` and `List*` policy they never received one. On Claude Platform on AWS, the HTTP method does not decide the IAM action. Polling for Claude Managed Agents environment work requires `ProcessEnvironmentWork`, not `GetEnvironment`. That action authorizes five routes:

```text
GET  /v1/environments/{id}/work/poll
POST /v1/environments/{id}/work/{work_id}
POST /v1/environments/{id}/work/{work_id}/ack
POST /v1/environments/{id}/work/{work_id}/heartbeat
POST /v1/environments/{id}/work/{work_id}/stop
```

She can add `aws-external-anthropic:ProcessEnvironmentWork` to a custom policy for the worker. Alternatively, she can attach the AWS managed policy `AnthropicSelfHostedEnvironmentAccess`, which includes that action along with `GetEnvironment`, `GetSession`, `UpdateSession`, `GetSkill` and `CallWithBearerToken`.